The two cursor errors of the local session messages endpoint in the Claude Platform Compliance API share a status (400) and a type (`invalid_request_error`), yet each has its own fix. Local sessions are those that run on users' machines.

```text
The page parameter is not a valid cursor for this request.
```

For this body, resend the unmodified `next_page` value to the endpoint and session that issued it.

```text
The page cursor has expired. Restart the walk without a page parameter; results will reflect the current retention boundary.
```

For this one, remove `page` and begin the pass through the pages again.